The `is-this-a-problem` skill in Anthropic's product-legal plugin (repository anthropics/claude-for-legal) takes the question itself as its argument:

```
/product-legal:is-this-a-problem "Can we use customer logos on the pricing page?"
```

Its instructions tell Claude to answer in one minute with one of three calls: ✅ Fine, ⚠️ Needs a look, or 🛑 Hold. The call comes with one sentence explaining why. When the verdict is ⚠️ or 🛑, the skill also directs Claude to name the next step.